# Extending the reach of Claude Code: language servers, the browser and MCP tools

Claude Code is Anthropic's agentic coding tool. It lives in the terminal, understands a codebase and takes natural language commands. Three releases in the 2.0 series concerned the things outside Claude Code that it works with.

Version 2.0.74 addressed code intelligence by adding an LSP tool. LSP stands for Language Server Protocol, and the tool provides features such as go-to-definition, find references and hover documentation. The terminal itself received attention in that release too, since the `/terminal-setup` command gained support for four terminals: Kitty, Alacritty, Zed and Warp.

The browser had come two versions earlier. Claude in Chrome shipped in 2.0.72 with a Beta label. It works together with the Chrome extension, found at https://claude.ai/chrome, and lets a user control their browser directly from Claude Code.

MCP servers are a third point of contact. Such a server offers tools, prompts and resources to Claude Code, and tool permissions determine which of its tools are allowed. In 2.0.70 those permissions gained a wildcard syntax:

```
mcp__server__*
```

A rule written in this form applies to all tools from a server, whether the rule allows them or denies them.

In release order, the MCP wildcard came first (2.0.70), Claude in Chrome (Beta) second (2.0.72) and the LSP tool last (2.0.74).